Claude Code was in use by 600 people at Quantium, the Australian AI and data analytics company, according to Justin Spratt, Executive, AI Partnerships at the firm. Those 600 were drawn from the 1,200 employees to whom Quantium had rolled out Claude Enterprise. In his Q&A with Anthropic, Spratt said the group covered data scientists, engineers, consultants and back office team members.